Can one agent take a TypeScript file, an XML export and a Markdown readme in the same job? Yes: code, structured data and plain documents all count as workable input, as do archives and binaries, because an agent in Claude Managed Agents, currently in beta, handles any type of file mounted into its session. In the Python SDK, each uploaded file becomes one entry in the `resources` array passed at session creation:

```python
resources = [
    {"type": "file", "file_id": "file_abc123", "mount_path": "/app.ts"},
    {"type": "file", "file_id": "file_def456", "mount_path": "/export.xml"},
    {"type": "file", "file_id": "file_ghi789", "mount_path": "/README.md"},
]
```